The structured outputs model list on Claude Platform contains exactly two IDs that end in a date. They are `claude-haiku-4-5-20251001` and `claude-opus-4-5-20251101`. Other supported entries, such as `claude-haiku-5-5` and `claude-opus-4-6`, have no date suffix. Structured outputs makes Claude's response follow a JSON schema sent with the request, and both dated models support it.